Passing review once doesn't exempt later releases of a plugin from inspection. Automated validation and a security scan run on every version of a plugin bundle submitted to Anthropic's directory of Claude plugins and connectors, from the first release onward. This repeat checking for bundles sits on top of a general rule of the directory: no submission, whether a plugin bundle or an MCP connector, is listed until Anthropic has checked it.